**My browser driver has its own constructor because it needs a backend argument. How do settings like the URL policy still reach the SDK?**

Accept them in your constructor and pass them up to `BetaAbstractBrowserToolset20260801`, the base class of Claude's browser toolset (beta in the Python and TypeScript SDKs). Python collects them as keyword arguments:

```python
def __init__(self, backend, **options):
    super().__init__(**options)
    self.backend = backend
```

With that, `MyBrowser(backend, url_policy=url_policy)` delivers the policy, a function that checks `navigate` URLs, to the base class. TypeScript types the parameter as `options: Omit<BetaBrowserToolsetOptions, "browserState"> = {}` and calls `super({ ...options, browserState: ... })`. The `browserState` key is left out of the type because the driver supplies that state-report function itself. A caller then writes `new MyBrowser(backend, { urlPolicy })`. Without a URL policy, the SDK checks no URL.